**Why a TRES export can fail with an empty `errors` array**

Checking only the GraphQL `errors` array can hide a failed TRES Finance export. When a query declares a variable with the wrong type, the request gets HTTP 400, no report is produced, and the MCP `execute` tool reports the problem in an `error` / `error_type` field instead. The TRES Finance plugin's tres-report-create skill attributes this to strict validation of variable types by the BFF, the server that receives the GraphQL queries.